Having decided which parts of a theatre poster series to hand to AI, a printmaker wants a quick way to test her own judgment before she meets her studio collective. The Delegation and Diligence lesson of Claude Academy's AI Fluency for Creative Work course closes with two self-checks that suit the moment.

The first asks whether she could defend a Delegation call, meaning a decision about what work goes to AI, if a peer challenged it. She can picture a member of the collective questioning each choice and see whether she has an answer. The second concerns Diligence, the three checks named Creation, Transparency and Deployment that help people delegate responsibly. It asks which of them she found herself wanting to skip, and what that tells her.